The Outbound Calling table in the Zoom plugin's granular OAuth scopes reference (anthropics/knowledge-work-plugins) lists six Zoom Phone endpoints at each of four levels: account, site, user and common area. Two of the six concern where calls go, one to get the outbound calling countries and regions and one to update the countries or regions. The remaining four concern exception rules: list them, add one, update one and delete one.